**Retrieving per-member Claude Science metrics by API**

An organization on an Enterprise plan that wants Claude Science numbers broken down by member can request them programmatically and get them next to usage of its other products. The request is:

```
GET /v1/organizations/analytics/users
```

The Claude Science values appear in the object named `science_metrics`. This endpoint belongs to the Claude Enterprise Admin API, which isn't offered outside Enterprise plans.